An Enterprise organization that has regulatory requirements to meet may want Claude data inside the compliance dashboards it already runs. Its administrators can set that up, have potential issues flagged automatically, and handle data retention by deleting selectively, while its compliance team builds systems for continuous monitoring and automated policy enforcement. Anthropic offers these capabilities through the Compliance API for Claude, announced on August 20, 2025.